**Setter reference: `BetaManagedAgentsGitHubRepositoryResourceParams.builder()`**

`BetaManagedAgentsGitHubRepositoryResourceParams.builder()` starts the description of a GitHub repository that a Claude Managed Agents session (beta) will mount, using the Anthropic Java SDK. Three calls fill it in:

- `.url(...)` identifies the repository.
- `.mountPath(...)` gives the place where the repository is mounted.
- `.authorizationToken(...)` provides the GitHub token.

A final `.build()` produces the object.

```java
BetaManagedAgentsGitHubRepositoryResourceParams.builder()
    .url("https://github.com/org/backend")
    .mountPath("/workspace/backend")
    .authorizationToken("ghp_your_github_token")
    .build()
```